Very small constants worry Hana, a physics lab coordinator. She has been typing out long strings of zeros when she tests agent tools, for fear that shorthand such as 6.626e-34 will be rejected.

With the example `calculator` tool in the Claude Cookbook "Tool evaluation" recipe (September 2025, Python), the shorthand works: the tool handles scientific notation correctly. The sample report's photon task asked for the energy at a wavelength of 550 nanometers using E = hc/λ. The agent (the recipe's code sets the model to `claude-sonnet-4-6`) passed this as the `expression` parameter:

```python
6.626e-34 * 3e8 / (550e-9)
```

The tool returned 3.614181818181818e-19 on a single call, and the agent reported `3.61e-19`, matching the ground truth. Its Feedback still suggested a brief description of acceptable syntax formats, especially for scientific notation, because the tool's schema has no description.